Your application's propagator, registered with OpenTelemetry, is what the Anthropic SDK uses to write tracing headers on each request to the Claude API. With the W3C trace context propagator registered, requests carry `traceparent`. Without it, that header doesn't appear. If the propagator also writes baggage (key-value pairs in the W3C `baggage` header), the SDK sends your baggage to the API with every request. Registering only the W3C trace context propagator shares the trace context and leaves baggage out.